**The first step when a Zoom React Native app starts**

Before any SDK initialization or meeting action takes place, a React Native app built on the Zoom Meeting SDK has a job to do at bootstrap, which is to wrap its tree. The partner-built Zoom plugin for Claude, found in the anthropics/knowledge-work-plugins GitHub repository, lists this first in its recommended lifecycle, ahead of `initSDK`. The name of the wrapper is `ZoomSDKProvider`.